To keep its saved history small, a sports-league scheduler stores only the user's request and what Claude Opus 5.6 said, skipping the tool outputs. The plan is to resume from that list whenever streaming fails midway through building a season.

The Claude API will refuse it. When a turn continues through tool use, it has two halves: the assistant message that requests the tools and the `tool_result` user turn that answers it. A history holding the assistant half without the tool-result half is rejected.

With the Python tool runner, `client.beta.messages.tool_runner(..., stream=True)` in the beta namespace, the scheduler records both. It appends the message from `stream.get_final_message()`, confirms that `stop_reason` is `tool_use` or `pause_turn`, and then appends `runner.generate_tool_call_response()` when the value is not `None`. The exception is a paused turn, which has no tool results to store. A new runner can start from this complete list.